A regional fitness brand belongs to a holding company, and its developer was handed the holding company's Analytics API key, a parent organization's key, to build a report of Claude spend by cost label. That key won't do: a parent organization's key can't report by project tag, the key-value label on a claude.ai project.

Usage and Cost Analytics API reports by project and project tag need an Analytics API key with the `read:analytics` scope. The primary owner turns on the Analytics API and creates the key, so the developer's request goes to the brand's primary owner.

Tooling needs a check as well. Anyone who uses a client SDK or the `ant` CLI for these reports needs the latest version. The feature is in beta (header `analytics-usage-cost-2026-08-24`) and exists only for Claude Enterprise organizations.